`left_click` and `right_click` are browser tools in Anthropic's beta Messages API that click at a viewport coordinate or on an element by reference. Each takes a `target` of type `BetaBrowserClickTarget` (a coordinate or an element reference), an optional `tab_id` and an optional `modifiers` string. `modifiers` is a modifier key chord held for the duration of the action, for example "shift", "ctrl+shift" or "cmd+alt".

```json
{
  "name": "left_click",
  "toolset_name": "browser",
  "input": {
    "target": {"type": "ref", "ref": "ref_7"},
    "modifiers": "ctrl+shift"
  }
}
```